**Writing a thin client that covers every skill operation**

A team wrapping skill management on Claude Platform in its own library needs eight functions for full coverage. Four let callers create a skill, list skills, read one skill's details and delete a skill; these map to CreateSkill, ListSkills, GetSkill and DeleteSkill. Another four do the same jobs for a skill's versions and map to CreateVersion, ListVersions, GetVersion and DeleteVersion. Together they make up the Claude Skills API, rooted at `/v1/skills`, which has left beta.